Prompt caching and its automatic form work together on Claude Platform as follows. Prompt caching lowers processing time and cost because a prompt prefix cached from a recent request is used again. Automatic caching is the variant that needs only one top-level `cache_control` field. With it, the cache breakpoint goes on the last cacheable block, and it moves forward as the conversation grows.